**Which dependency versions does the mcp-builder skill's template use for an MCP TypeScript SDK v2 server, and can a stdio server trim the list?**

The template package.json in the SDK v2 guide of the mcp-builder skill, in Anthropic's anthropics/skills repository, lists these runtime dependencies:

```json
"dependencies": {
  "@modelcontextprotocol/express": "^2.0.2",
  "@modelcontextprotocol/node": "^2.1.1",
  "@modelcontextprotocol/server": "^2.3.1",
  "express": "^5.1.0",
  "zod": "^4.2.0"
}
```

The client package, `@modelcontextprotocol/client` at ^2.3.1, is a dev dependency. A server that uses only stdio can drop `express`, `@types/express` and the two adapter packages, `@modelcontextprotocol/express` and `@modelcontextprotocol/node`. That leaves `@modelcontextprotocol/server` and `zod` as its runtime dependencies.